**`--base-dir` and write access**

`--base-dir` sets the base directory of a runner, the process that runs cloud sessions in a Claude Code self-hosted environment (public beta on Team and Enterprise plans). It normally defaults to `/workspace`. At startup, before it registers, the runner creates the directory and checks that it can write there. On failure it exits with `cannot create or write to base directory`. A runner started as root creates the default `/workspace` on its own. For a non-root runner, either create the directory and give the runner's user ownership first, or point the flag at a directory that user already owns.